**Two platforms show the same household with wildly different numbers. What does the estate-and-tax-brief skill do with that?**

It applies the Magnitude-Conflict Convention. This rule in the Claude for Financial Advisors skill covers the case where two systems were pulled anyway and return the same household at figures apart by orders of magnitude. Claude is told to do two things. It names the conflict, so the advisor knows the systems disagree. It also excludes the outlier's figures from every table and total in the brief, rather than quoting those figures as evidence.